At Henrik's manufacturing company, policy does not permit consenting to a third-party multi-tenant application. His plan to bring Claude for Outlook to the purchasing team on Amazon Bedrock stalled at the step where an administrator grants Anthropic's app access to Microsoft Graph, the service the add-in uses to read mail and calendar data.

Claude for Microsoft 365 supports an alternative: the organization's own app registration. Henrik registers a single-tenant application in Microsoft Entra with the same delegated Graph permissions, which are `Mail.ReadWrite`, `Calendars.Read`, `User.Read`, and `offline_access`. He then provides that application's client ID to the setup wizard as `graph_client_id`. Admin consent for those permissions is still required, but it is granted through the company's own Entra app registration instead of Anthropic's app.